`budget_reached` is the `stop_reason` a Claude Managed Agents session reports when it idles at its budget, the spending cap set at creation. The session resumes after `POST /v1/sessions/$SESSION_ID` is sent with a higher `max_list_cost`. It also resumes if that request removes the budget, which is a one-way change made with this body:

```json
{"budget": null}
```